A solutions architect has a client's wish list for a Windows app built on Zoom: an immersive view, documents, reminders and production studio features. He must report which of these less common items can be reached from code.

The Zoom plugin's Windows Meeting SDK controller list, in Anthropic's knowledge-work-plugins repository, is dated to SDK v6.7.2 and goes well beyond audio, video and chat. A controller is the object that operates one feature, obtained from `IMeetingService`. The list includes:

- `GetMeetingRawArchivingController()`: raw archiving
- `GetMeetingReminderController()`: meeting reminders
- `GetMeetingRealNameAuthController()`: real name auth
- `GetMeetingAANController()`: labelled Auto Accept Notification
- `GetMeetingImmersiveController()`: immersive view
- `GetMeetingDocsController()`: documents
- `GetMeetingIndicatorController()`: meeting indicators
- `GetMeetingProductionStudioController()`: production studio

All four client items have a getter. The list gives only short labels, so he reads the SDK's `.h` header files to learn each controller's methods and events.